`user_profile_ids[]` is an optional query parameter of the List Workspaces endpoint (`GET /v1/organizations/workspaces`) in the Claude API's beta organization API. It takes an array of up to 10 user profile IDs, which have the form `uprof_...`, and returns only Workspaces with one of those profiles attached. The backward pagination cursor `before_id` isn't accepted with this filter; page forward with `after_id` instead.

```bash
curl -G https://api.anthropic.com/v1/organizations/workspaces \
    --data-urlencode 'user_profile_ids[]=uprof_01SDCCSbTxrXDpWc1phhtcfK' \
    -H 'anthropic-version: 2026-10-21' \
    -H "Authorization: Bearer $ANTHROPIC_API_KEY"
```